Reaching an audience with an email drafted and previewed in chat takes two further steps: connecting or creating an account, and importing the email. The account in question is a Constant Contact account, and these steps are the ones that the Claude marketplace listing gives for sending from the Constant Contact app.